**Changing a Zoom meeting or its status**

Updating a meeting's status takes `PUT /meetings/{meetingId}/status`, whereas updating the meeting itself takes `PATCH /meetings/{meetingId}`, so the two differ in both method and path. Fetching and deleting the meeting use `GET` and `DELETE` on `/meetings/{meetingId}`. According to the Zoom Meetings API reference in the Zoom plugin for Claude (anthropics/knowledge-work-plugins), the operation IDs are `meetingStatus` for the status change, `meetingUpdate` for the update, `meeting` for the fetch and `meetingDelete` for the deletion.